**What decides the API version behind my Go requests?**

*We stay on the newest patch of whatever Anthropic Go SDK major version we have, so I've always told my team we're on the latest Claude API version too. Someone pushed back. Were they wrong?*

They were right. Every request to the Claude API uses an API version, and in the Go SDK it is tied to the SDK's major version. Your requests use the API version that was current when that major version was released. Patch and minor updates within the same major version therefore leave you on the same API version.

Moving to a new API version means upgrading to a new major version of the SDK. Version 2.0.0, for example, is the first to use API version `2026-10-21`.